**Choosing which model a Claude Code skill runs on**

A skill can ask for a specific model for one turn, but the request depends on how the skill starts. Typing `/name` applies it. An invocation by Claude leaves the session on its current model, and plan mode, auto mode or model restrictions can have that effect too. For a skill marked `context: fork`, the choice becomes the per-invocation model of the forked subagent. The frontmatter field behind this is `model` in `SKILL.md`. Give it any `/model` value, or `inherit` to use whichever model is active.

```yaml
---
context: fork
model: inherit
---
```